**Q: Our codebase is huge. What keeps the feasibility report from the Claude Code Migration Kit honest if nobody can read the whole thing?**

The feasibility prompt in Anthropic's Claude Code Migration Kit (`prompts/00-feasibility.md`) sets an evidence rule. Each claim in the report needs a file path or a count that was actually gathered, and anything lacking one must be labeled an assumption. When the codebase is too big to read fully, Claude is instructed to sample and to say what it skipped.

That standard applies from the first part of the analysis, the case for leaving the current language. The prompt wants that case built from "pain instances in this code, not the language's reputation."